**Why a Claude for Microsoft 365 deployment with Outlook has two manifests**

Microsoft's add-in schema for mail applications differs from the one for Excel, PowerPoint, and Word, so a single manifest cannot cover all four apps. An organization deploying the Claude add-ins on a third-party platform (Amazon Bedrock, Google Cloud Vertex AI, Microsoft Foundry, or an LLM gateway) therefore makes two separate custom app uploads when it wants Claude for Outlook as well. Telling the setup wizard about the Outlook deployment produces the second file next to `manifest.xml`, under the name `manifest-outlook.xml`.